How charged a designed binder is, and where the charge gathers, can be described at several scales. For the whole chain there are pI (isoelectric point), net charge at pH 7.4 and the D, E, K, R fraction. Along the sequence there are the longest charged run and the most extreme net charge in any 10-residue window. On the structure there are the largest K, R (positive) and D, E (negative) surface regions, each a 10 Å neighbourhood sum of exposed surface. These make up the charge descriptors in Binder Gauntlet's back-tests.